`claude_project_deleted` is an activity type that the Claude Compliance API Activity Feed does not record when the organization's retention policy is what removes the project. The same gap applies to `claude_chat_deleted` for chats and `claude_published_artifact_deleted` for published artifacts. Deletions made by the retention policy produce none of these three activities. Finding no `*_deleted` activity for an item therefore does not prove that the item still exists.